The history-editing check on Claude Opus 5.6 and Claude Sonnet 5.6 is the Claude API's check on conversations whose earlier turns were edited, since such edits invalidate thinking blocks. These two models enforce it for every account. Their thinking blocks have two further limits: they do not carry over to models released earlier, and they work only in the account that produced them or in an account linked to that one.